A skill built for a business owner can fail in two ways: nobody uses it, or it does damage while running unattended. Anthropic's Small Business plugin catalogs the mistakes behind both outcomes, pairing each with the reason it matters and contrasting a bad example with a good one. That catalog is the reference file `gotchas.md`, which belongs to the plugin's build-agent skill and is published in the anthropics/knowledge-work-plugins repository on GitHub.